Two problems follow from creating resources one level too high in the claude-quickstarts self-hosted sandbox demos for Managed Agents. First, the resources of all the poller demos (`docker/`, `docker-memory/`, `archil/` and `openshell/`) get created too, because the command descends into their directories. Second, a `claude-lock.json`, the file holding resource IDs, is left at the top and is the first one found by each directory beneath it. For these reasons the `CLAUDE.md` runbook says never to run `ant apply` from `managed-agents/self-hosted-sandboxes/` itself.